# Questions and answers: deploying Claude structured outputs

Structured outputs make Claude's JSON responses, or the inputs of tools set to `strict: true`, follow a JSON Schema.

**Is the feature in beta on any cloud?**
Its status is stable on Microsoft Foundry, on Claude Models on Google Cloud in both the Google managed and Anthropic managed variants, on Claude Platform on AWS, on Amazon Bedrock and Amazon Bedrock (bedrock-runtime), and on the Claude API.

**Which Opus and Sonnet models can I use?**
The Opus models are claude-opus-4-5-20251101, claude-opus-4-6, claude-opus-4-7, claude-opus-4-8, claude-opus-5, claude-opus-5-5 and claude-opus-5-6. The Sonnet models are claude-sonnet-4-6, claude-sonnet-5, claude-sonnet-5-5 and claude-sonnet-5-6.

**Which other models support it?**
Haiku support covers claude-haiku-4-5-20251001 and claude-haiku-5-5. Fable support covers claude-fable-5, claude-fable-5-1 and claude-fable-5-2. For Mythos, the list is claude-mythos-preview, claude-mythos-5, claude-mythos-5-1 and claude-mythos-5-2.

**Do all supported models follow identical schema rules?**
No. On Claude 5.5 and earlier models, some rules and limits are different.

**What is kept after a request?**
Only the JSON schema, which is cached for as long as 24 hours from the last time it was used. Your prompts and Claude's outputs are not stored. The feature's eligibility for zero data retention (ZDR) is classed as qualified, and restrictions apply to Covered Models.

**Are strict tools treated differently from JSON outputs?**
The retention terms cover strict tool use too, since it relies on the same grammar pipeline. The two features also share one set of limitations on standard JSON Schema.